**I've shipped a few SDK integrations, so let me confirm my reading: with `@zoom/meetingsdk-react-native`, the fields I can't skip on `joinMeeting` are the meeting number and the user's name?**

That's correct, going by the React Native join-meeting example in the Zoom plugin, a partner-built Claude plugin in the anthropics/knowledge-work-plugins GitHub repository. Its notes say that `meetingNumber` and `userName` "are required by wrapper validation", the wrapper being the `@zoom/meetingsdk-react-native` package. Both fields belong in the object you pass to `joinMeeting`:

```tsx
import { useZoom } from '@zoom/meetingsdk-react-native';

const zoom = useZoom();

await zoom.joinMeeting({
  userName: 'participant-name',
  meetingNumber: '123456789',
  password: 'meeting-password',
  userType: 1,
});
```

Those two may not be all a given meeting needs. The same notes say a meeting's settings may also make `password` mandatory.